**Q: We run Claude on several clouds. What's the unit of separation between ZDR-eligible and ineligible customer traffic on each one?**

Requests for end customers eligible for zero data retention (ZDR) must be kept apart from the rest on the models your terms cover. The boundary varies by platform:

| Platform | One per group | Send to your Anthropic account team |
| --- | --- | --- |
| Claude API, Claude Platform on AWS, Claude Models on Google Cloud (Anthropic managed) | Workspace | |
| Amazon Bedrock | AWS account | Each group's account IDs |
| Claude Models on Google Cloud (Google managed) | Google Cloud project | Each group's project numbers, noting which group each serves |
| Microsoft Foundry | Azure subscription | Each group's subscription IDs |

On Microsoft Foundry, the subscription holding eligible end customers has to be one with Legacy ZDR.